Code that parses a Claude Enterprise organization's tag keys reads them from a `data` array, next to which sits `next_page`. Expect objects whose `type` is `"project_tag_key"`, each with an `id` such as `tkey_011CBw5RtN2mKq8sHbYx3LdZ`, a `key` such as `team`, and the fields `allow_any_value`, `created_at` and `archived_at`. The array stops at 20 objects unless the request asks for more. This is the response shape of List Project Tag Keys, an Admin API request in the project tags beta.